# Four plausible beliefs about Claude API costs, checked against measurements

**"A 25-token status line is too small to affect the bill."** Position decides the effect. On August 18, 2026, Anthropic ran a 20-issue triage job on Claude Sonnet 5 with the 5-minute prompt cache and a changing 25-token line at the front of the system prompt. No tokens were read from the cache, and a run averaged $4.24 USD, which exceeded the job's cost with caching off.

**"Editing settings right after compaction makes caching cheaper than leaving them alone."** Compaction condenses a long conversation into a summary. In the August 24, 2026 triage-agent test on Claude Sonnet 5, sessions that switched effort and added a tool just after the first compaction had the lowest total. Their cache re-write cost, however, differed from unchanged sessions by under $0.01 USD. The gap came from their earlier low-effort requests and the unchanged arm's second compactions.

**"The cheaper timing must have cost accuracy."** The three August 24 arms (no changes, mid-session changes, changes right after compaction) each averaged 14.2 of 20 labels. The August 25 arm, which changed settings on the request that triggered compaction, averaged 14.7.

**"A lower compaction trigger saves money mainly because prompts hold fewer tokens."** On Claude Haiku 5.5, measured October 21, 2026, most of the saving came from avoiding the higher prices for prompts over 100,000 tokens. A request cost $0.00605 USD at the default 150,000-token trigger and $0.00181 USD at 90,000. Repriced with every prompt at the up-to-100,000-token rates, the default would cost $0.00206 USD, and the 90,000 trigger would save 12%.